**Questions and answers: frames, shares and conversion rates**

The answers below follow the `sql-queries` skill in the data plugin of Anthropic's knowledge-work-plugins repository.

**What separates a running total from a moving average?** The aggregate and the frame differ, the frame being the `ROWS BETWEEN` range inside `OVER`. The running total is `SUM(revenue) OVER (ORDER BY date_col ROWS BETWEEN UNBOUNDED PRECEDING AND CURRENT ROW)`. The 7-day moving average is `AVG(revenue) OVER (ORDER BY date_col ROWS BETWEEN 6 PRECEDING AND CURRENT ROW)`, which spans six earlier rows plus the current one.

**Which frame goes with first and last values?** Both `FIRST_VALUE(status)` and `LAST_VALUE(status)` are written with the full frame:

```sql
LAST_VALUE(status) OVER (PARTITION BY user_id ORDER BY created_at ROWS BETWEEN UNBOUNDED PRECEDING AND UNBOUNDED FOLLOWING)
```

**How does a row see its neighbors?** `LAG(value, 1) OVER (PARTITION BY entity ORDER BY date_col)` returns the previous row's value, and `LEAD(value, 1)` over that same window returns the next row's.

**How is percent of total computed?** Revenue is divided by a window sum. The expression `revenue / SUM(revenue) OVER ()` gives a row's share of everything, while `revenue / SUM(revenue) OVER (PARTITION BY category)` gives its share inside its category.

**Does the funnel pattern use windows for its percentages?** It uses grouped flags instead. Grouping by `user_id`, it marks each step, for instance `MAX(CASE WHEN event = 'signup_complete' THEN 1 ELSE 0 END) as step_3_complete`, and then sums the flags. A conversion rate divides one step's sum by the previous step's sum:

```sql
ROUND(100.0 * SUM(step_4_purchase) / NULLIF(SUM(step_3_complete), 0), 1) as complete_to_purchase_pct
```

**Why is `NULLIF` there?** It guards against division by zero when the previous step's sum is 0.